**Q: Windows laptop. Can I get Claude Code's Bash sandboxing on it, or is that a Mac and Linux thing only?**

You can use it on Windows, provided you run Claude Code in WSL2. From there, the requirements match Linux: the sandbox needs bubblewrap and socat. If your WSL2 system is Debian or Ubuntu, install both and then restart Claude Code:

```bash
sudo apt-get install bubblewrap socat
```

On Ubuntu, AppArmor can prevent bubblewrap from starting, so check for that if the sandbox doesn't come up. With Claude Code running in WSL2 and both programs in place, you can turn on Bash sandboxing, which limits where Claude's shell commands write and which websites and servers they connect to.